**Cache and token review for a video-rendering assistant**

A team's assistant on the Claude Messages API starts renders as async tool calls, which keep running and report back later through late results. Claude calls the wait tool when it needs to wait for one. The team uses prompt caching and context editing, and reviewed four points.

*Estimating size.* Token counting accepts these requests under the same rules as a Messages request. The number covers the wait tool, the text that the API adds to results, and any call that Claude still receives after a compaction summary.

*Delivering a finished render.* A late result is appended to the end of `messages`, so cached content usually stays valid. There are exceptions. Following an empty response, or a response the team leaves out, the cache can be invalidated from the previous result on. Right after a response that ends at a `compaction` block, it can be invalidated from the call's latest result before the block on.

*Clearing old results.* `clear_tool_uses_20250919` never removes async calls or their results, even finished ones. Render results can hold the prompt above the default `input_tokens` trigger, and then each new ordinary result can clear an older one and invalidate the cache again. The team set `clear_at_least` to clear in larger batches.

*Surviving slow renders.* A wait longer than the cache's lifetime loses the cache. Before expiry, the team resends the request that Claude answered with the wait call. In Python, with that request body kept as a dictionary:

```python
keep_alive_request = {**previous_request, "max_tokens": 0}
```

Some requests can't use `max_tokens: 0`, so the team confirmed that theirs qualified.